The founder of a growing software company notices that nobody can find anything without opening several tools, and she asks whether other firms started from the same mess before turning to AI. Anthropic's case study on Chronograph, a portfolio monitoring and analytics platform for private equity investors, describes a similar starting point. Before adopting Claude, Chronograph had limited engineering capacity and competing product priorities. Its business data sat in silos across HubSpot, Notion, Linear and internal databases, and teams couldn't efficiently reach insights across them. The cost showed up team by team. Customer success staff manually searched multiple systems before client calls. Sales representatives spent dozens of hours weekly on lead generation. Product and engineering teams relied on lengthy specification documents that slowed development cycles.